CursorBench, Cursor's internal model benchmark, treats the right answer as table stakes; what the team scores is whether the model understood what it was being asked. Cursor engineer Nate Schmidt contrasts this with many evals, which hand over a well-defined problem with constraints. Prompts from real users don't really look like that, he said in Anthropic's July 2026 customer story: "The model has to infer that the user has a problem and what they're trying to convey, identify the root cause, fix it, validate the fix, and report back."